Tom owns a bike shop and dislikes software that keeps nagging him to turn on recurring emails. He has just received a sales report he found helpful and wonders how often he'll be pushed to schedule it.

The answer under the report-pack skill in Anthropic's Small Business plugin is once. The skill tells Claude to offer the cadence, meaning the recurring schedule, a single time, after a run the owner found useful, and then never again. It holds the offer until after a useful run because a schedule offered on a pack nobody has seen is, in its words, "a subscription pitch." The question is plain: "Want this every Monday morning?" If Tom says yes, the cadence is saved with the report definition in the `report-builder` skill and confirmed in one line. If he says no or says nothing, the skill has Claude drop it for good.